# Troubleshooting MCP Group Charters

These entries address problems that arise when writing or applying a Model Context Protocol group charter under SEP-2149, a Final process proposal created 2025-01-15. The SEP is a historical record, so changes made after finalization are not reflected in it. It covers Working Groups (WGs), which produce deliverables, and Interest Groups (IGs), which facilitate discussion.

**A WG Lead waits for Core Maintainers before rescheduling a meeting.** Check the charter's authority table. In the SEP's example table, meeting logistics and scheduling are autonomous decisions of the WG Leads, and so is prioritizing proposals within the WG. The tables exist because community feedback flagged unclear authority; they show what can be decided alone and what must be escalated. IGs have no such obligation, as they issue recommendations rather than binding decisions.

**An in-scope SEP was closed with no explanation.** The example table lets WG Leads triage and close in-scope SEPs on their own, on condition that the rationale is documented. Record the reason.

**The Leadership part has grown into a list of duties.** It is meant to be a Leads/Facilitators table with five columns: Role, Name, Organization, GitHub handle and Term. Requirements and responsibilities for leaders come from the governance rules.

**The draft defines its own escalation process.** Decision-making, membership tiers and escalation are fixed across all groups so that process does not diverge by accident. The charter holds what the group sets for itself: scope, leadership roster and deliverables.

**A new group has no one to list under Membership.** Omit it until members exist, then list them with their participation levels, if any.